**Migration note: does the cache setting change when moving from Claude Fable 5.1 to Claude Fable 5.2?**

Every per-token price drops in this move. Per million tokens, input goes from $10 USD at Claude Fable 5.1's launch prices to $8 USD at Claude Fable 5.2's list prices. The 5-minute cache write goes from $12.50 to $10 USD, the 1-hour cache write from $20 to $16 USD, the cache read from $0.25 to $0.20 USD, and output from $50 to $40 USD.

Claude Fable 5.2 defaults to `high` effort on the Messages API, and Anthropic's cache duration test left it there, so the figures below describe that effort level.

Two settings protect a prompt cache when a session pauses: the 1-hour cache, and the 5-minute cache held open by keep-alive requests, which resend the unchanged prefix with `max_tokens: 0`. Mean cost per 20-issue triage session, in USD:

| Pause schedule | 1-hour, Fable 5.1 | 1-hour, Fable 5.2 | Keep-alive, Fable 5.1 | Keep-alive, Fable 5.2 |
| --- | --- | --- | --- | --- |
| None | $3.09 | $2.66 | $2.29 | $2.23 |
| 10% of turns | $2.96 | $2.82 | $2.36 | $2.29 |
| Every turn, 6 minutes | $3.01 | $2.61 | $2.62 | $2.50 |

On both models the 1-hour cost stayed nearly flat and the keep-alive cost rose only a little as pauses were added.

Long pauses also ranked the same way on both. With 45-minute pauses on a 5-issue session, Claude Fable 5.1 cost $0.59 USD with the 1-hour cache, $0.71 USD with keep-alive, and $1.68 USD with the plain 5-minute cache. Claude Fable 5.2 cost $0.53, $0.65, and $1.43 USD. The keep-alive means exclude sessions that lost keep-alive requests.

On this job, a choice between these two settings made for Claude Fable 5.1 would have held on Claude Fable 5.2.